Overnight, the automated test build for Sofia's mobile app went red. As the release engineer, she needs to find the right build and see evidence of what failed before the morning meeting.

The BrowserStack plugin for Claude lists build and debugging tools suited to this. For identifying builds, there are `getBuildId` and `listBuildId`. For investigating them, there are `getFailureLogs`, `fetchRCA`, `fetchBuildInsights`, `fetchAutomationScreenshots`, and `fetchSelfHealedSelectors`. The plugin also lists a tool named `help-asset-upload`. Its listing says users can pull failure logs and get AI root cause analysis, an AI explanation of why a failure happened, from plain English prompts. Sofia can therefore ask in a sentence for last night's failure logs and the root cause.